**Decision guide: which part of the Synthflow plugin fits the task**

The Synthflow plugin in the Claude plugin marketplace gives Claude Code a connection to Synthflow AI, a voice-agent platform, by way of the MCP (Model Context Protocol) server that Synthflow hosts. The cases below match common situations to what the plugin's listing describes.

**You have a question about Synthflow and have not signed in.** The docs-search connector fits this case. It lets Claude look up Synthflow setup and features, and no sign-in is needed for it.

**You have written a voice-agent prompt that is not yet deployed.** The prompt-review skill is meant for this stage. It checks the prompt for contradictions, missing context, tool/action alignment and escalation gaps.

**You need a new assistant.** Describe it in a request. One example prompt in the listing asks for an inbound support assistant with a friendly tone that greets callers and sends billing questions to a human.

**You want to know why people are calling.** Another example has Claude pull the transcript and outcome of the last 10 calls and summarize the most common reasons for them.

**You suspect that one agent's calls are going badly.** The listing's example asks for a review of the last 100 calls of an Appointment Booking agent, with anything that went wrong flagged.

**You are unsure how phone numbers are allocated.** A workspace audit is the example given for this: it asks which assistants lack an assigned phone number and which numbers are unused.